Someone who wants Claude to produce branded short links, follow their click analytics, and keep the links in their documents healthy can add a plugin built for those tasks. That plugin is Linkly, found in the Claude marketplace. The official Linkly MCP connector powers it, and it comes with two components: the `/shorten` command and the link-hygiene skill.